Three employees, each described by name and ID, budget limit, travel spending and amount exceeded, made up the report that Claude's code printed at the end of a Q3 travel expense analysis. Grace Taylor (ENG007), for example, appeared with a $5,000.00 limit, $5,289.35 spent and $289.35 over. Individual expense records were absent from that output, and `claude-sonnet-4-6` restated the printed numbers in its final text summary. This was the Claude Cookbook's November 24, 2025 demonstration of Programmatic Tool Calling (PTC) with the Claude API, in which tools are called and their results processed by code inside the code execution environment.